**Q: I register MCP servers in Claude Code by passing JSON as an argument, and my token ends up in the command itself. Can I avoid that?**

Yes. Claude Code 2.1.327 (November 17, 2026) added a form of `claude mcp add-json` that takes `-` in place of the JSON. It reads the MCP (Model Context Protocol) server's JSON from stdin, so tokens can stay off the command line:

```bash
cat server.json | claude mcp add-json my-server -
```

The general shape is `claude mcp add-json <name> -`. One limit applies: the stdin form is not available inside a Claude Code session, so run it outside one. `claude --version` shows which version you have installed.